**Why did a scheduled prompt fire? (TypeScript Agent SDK)**

Tokens like `manual`, `retry`, `catch_up`, `api` and `scheduled` explain the cause of a scheduled prompt arriving in a Claude Code session. They come from one of two senders: Anthropic servers, for a cloud scheduled task's deliveries, or the application, for a run it declares as scheduled. Expect no value when neither party supplied one. From TypeScript Agent SDK v0.3.280, the token appears on task notifications whose subkind is `scheduled-trigger`, in the `origin` field named `fireReason`.

```typescript
{ kind: "task-notification", subkind: "scheduled-trigger", fireReason: "retry" }
```